Setting only the effort level of a geo-pinned agent has a side effect in Claude Managed Agents. Consider an agent whose model requests are pinned to `"us"` receiving this update through `POST /v1/agents/{id}`:

```json
{"model": {"id": "claude-opus-5-6", "effort": "high"}}
```

The pin is cleared, and the agent's model requests then follow the workspace's default inference geo. The cause is that all `model` fields other than `effort` are replaced together with the object, and this object omits the field holding the pin, `inference_geo`.